**Do all tunneled MCP server URLs end in `/mcp`?**

They don't, since the tunnel has no say in the path. With MCP tunnels on Claude Platform (research preview), the host of a private Model Context Protocol (MCP) server's URL is `<subdomain>.<your-tunnel-domain>`. The proxy, which is the routing component in your network, picks the upstream server by hostname and forwards the path untouched. Use whichever path your server listens on. FastMCP's `streamable-http` transport serves at `/mcp`, giving a URL like `https://echo.YOUR_TUNNEL_DOMAIN_HERE/mcp`. Other servers might use `/` or a custom path, so check your server's documentation.